# Design note: when "Run in background" appears in the Claude Code VS Code extension

A subagent is an agent that Claude spawns during a conversation, and a nested subagent is one spawned by another subagent. The Claude Code extension for VS Code draws these relationships in its agent map, where you can see which agent each subagent branches from.

**When the action shows.** **Run in background** is tied to waiting. For a subagent that Claude spawned from the main conversation, the action is visible as soon as Claude begins waiting for it. Commands have a short delay, and the action appears under them after about two seconds.

**Why it is usually absent.** By default in VS Code, most subagents never display the action. The agent map explains any single case:

| The subagent branches from | Why there is no action | What you can do |
| - | - | - |
| The main agent | It started in the background, so Claude isn't waiting for it | Keep working as you are |
| Another subagent | The action exists only for subagents that the main agent spawned | End it early with **Stop agent** if you need to |

**Ending a nested subagent.** Click the nested subagent's row in the agent map, then click **Stop agent** on its card. If another subagent was waiting for the one you stopped, that subagent continues.